**Latency optimization is separate from Claude API cost optimization**

Latency optimization, the work of making Claude API workloads respond faster, involves a different set of tradeoffs than cost optimization. The Claude Cookbook guide "Cost Optimization on the Claude API," published August 9, 2026, does not cover it and said at that time that a follow-up cookbook on latency was planned. Readers should treat that guide as a cost reference only, since some of its techniques, such as the Batch API, lower the bill by adding delay.